**Working directory and arguments for `ant apply` in CI**

`ant apply`, when a CI job uses it to sync Claude Managed Agents files (Anthropic CLI 2.18.0 or later), runs from the directory that holds `claude-lock.json`, which is normally the repo root. Its arguments are the resource directories the project actually has. A project with `agents/` and `environments/` previews with:

```sh
ant apply --dry-run agents environments
```

Avoid `.` here, because walking it also applies look-alike files found elsewhere in the repo.